The 3-statement-model skill in Anthropic's anthropics/financial-services repository has Claude show the user two integrity checks. After building the Balance Sheet, Claude presents the balance check, Assets = Liabilities + Equity, for every period and gets confirmation before moving on. After building the Cash Flow Statement, it presents the cash tie-out, Cash Flow ending cash = Balance Sheet cash, and confirms before finalizing.